**My CLI prints whole event objects from a Claude Managed Agents session, which is unreadable. I only want the words the agent writes. Where are they?**

They are in `agent.message` events. Each one has a `content` array of blocks, so the text sits one level below the event. Loop over `event.content`, keep the blocks whose `type` is `"text"`, and read `block.text`. With the beta session stream in the Anthropic TypeScript SDK:

```typescript
const stream = await client.beta.sessions.events.stream(session.id);
// send the user.message here, after the stream is open

for await (const event of stream) {
  if (event.type === "agent.message") {
    for (const block of event.content) {
      if (block.type === "text") process.stdout.write(block.text);
    }
  }
}
```

This snippet handles output only. A complete loop also answers paused tool calls and checks the session status events to know when to stop.